"Every positive has a negative" is an authoring rule in the commerce-evals skill of the commerce-builder Claude Code plugin (anthropics/commerce-agents). It requires that each case asserting a component, a skill load, a gate, a disclosure, or a memory write be matched by a case in the same niche asserting its absence. The rule also applies to refusals: a case where the agent should refuse gets a should-serve counterpart.